When an AI system's provider is established outside the EU, two roles can come into play. The party that brings the system into the EU is the importer, and an EU-established party acting on the provider's behalf is the authorized representative. A third party that makes a system available on the EU market, without being the importer or the provider, is a distributor. This is how the cold-start-interview skill in Anthropic's ai-governance-legal plugin explains these EU AI Act roles to users.